**What "overage billing is not enabled for this organization" means**

A 400 response reading "overage billing is not enabled for this organization" signals that usage credit billing is off, which the Primary Owner can change under Billing settings in Claude. A different 400, "this endpoint is not supported for this organization type", signals that the organization lacks an Enterprise plan. Either message can come from calls under `/v1/organizations/spend_limits` or `/v1/organizations/spend_limit_increase_requests`, the spend limit and increase request resources of the public beta Claude Enterprise Admin API.